**Getting a verdict on an upload**

Can an uploaded file receive an allow or deny verdict the way a prompt does? For Claude Enterprise organizations using Inference hooks, it can, through a beta capability named file checks. The verdict comes from the AI security server, the endpoint that the organization connects. Large uploads call for care: an HTTP `413` from that server is a failure, so with **Send file content** on, repeated refusals of big request bodies can trip the circuit breaker that stops enforcement. The remedy is to accept the full request size or to lower **Largest file size (MB)**.